**Freshness and minimum volumes of Claude directory server metrics**

Server metrics for Claude directory connectors, shown in the developer portal, are a beta feature. They are computed once a day from directory usage and may be up to 24 hours behind. Low-volume data is left out according to three thresholds: a time window is omitted if it has fewer than 5 calls, a per-tool row if it has fewer than 5 calls, and a per-product row if it has fewer than 50 calls.